**The 60 messages per second limit in the Zoom Video SDK**

Sixty messages per second is the ceiling for the Zoom Video SDK command channel, the feature that lets session participants exchange custom data. An app that may send commands quickly should throttle its sender with rate limiting so it stays within that figure. The Windows example in the partner-built Zoom plugin states that going over the limit produces Error 8 (Too Frequent).